**Q: A teammate told me that when Terraform reads an Anthropic service account, the role comes back as either admin or developer. Is that the whole list?**

Yes, your teammate is right. The `anthropic_service_account` data source in the Anthropic Terraform provider has a read-only String attribute, `organization_role`, that gives the org-level role of the service account, a named non-human identity in your organization. The available values are "admin" and "developer". To see which one an account has, look it up by ID and output the attribute:

```hcl
data "anthropic_service_account" "example" {
  service_account_id = var.service_account_id
}

output "service_account_role" {
  value = data.anthropic_service_account.example.organization_role
}
```

The data source only reports the role, so you can't assign a value to `organization_role` in that block.